`clear_at: "next_user_message"` is a Claude API field for a mid-conversation system message, meaning a `role: "system"` entry inside `messages`. It scopes a reminder to one turn with no deletion from history. The field requires the beta `mid-conversation-system-clear-at-2026-08-21`. It works on the platforms and models that support mid-conversation system messages: Claude Opus 5, 5.6, 5.5 and 4.8, Claude Fable 5, 5.1 and 5.2, Claude Mythos 5, 5.1 and 5.2, Claude Sonnet 5.6 and 5.5, and Claude Haiku 5.5. Claude Sonnet 5 is excluded.

```json
{"role": "system", "content": "Keep responses under 40 words.", "clear_at": "next_user_message"}
```